**Q: Does Spotify just have Claude compile iOS code, or does it actually work with the simulator?**

It goes beyond building. Boris Cherny, creator of Claude Code, asked Spotify's Niklas Gustavsson whether verification in Honk, Spotify's coding agent tool, extends to opening the iOS simulator and having the model start the app. Gustavsson, Chief Architect and VP of Engineering, said it can do those types of tests.

He added that Spotify has cases where it integrates the simulator and Claude to automate work such as going directly from designs in Figma to UI implementations. Spotify has been using that for porting, for example its TV apps from its iOS apps, and Gustavsson called it a very effective way for the company to work.